**Q: A teammate told me `peer-video-state-change` is the event to hook into for showing and hiding other people's video in the Zoom Video SDK for Web. Correct?**

Your teammate is right. `peer-video-state-change` fires when a remote participant starts or stops video. The events reference in the partner-built Zoom plugin, found in Anthropic's knowledge-work-plugins repository, marks it as critical and says to use it to render or remove remote videos. The payload carries two fields: `action`, which is `'Start'` or `'Stop'`, and a numeric `userId`. Render the remote video on `'Start'` and remove it on `'Stop'`.

```typescript
client.on('peer-video-state-change', (payload: {
  action: 'Start' | 'Stop';
  userId: number;
}) => {});
```